**Claude Code command-line flags and `claude --help`**

Command-line flags are options typed after the `claude` command to customize how Claude Code behaves. Examples include `--add-dir`, which grants access to extra working directories, and `--append-system-prompt`, which adds text to the default system prompt. Running `claude --help` shows flags, but its output is incomplete: it doesn't list every flag that Claude Code accepts. A flag that is missing from the help text can therefore still be valid.

```bash
claude --add-dir ../apps ../lib
claude --help
```